**Q: Is Claude Code only for throwing together prototypes on a laptop?**

No. Anthropic's Founder's Playbook describes Claude Code as the agentic coding environment for a team's engineers, and the surface to use for writing, testing, or shipping software. It lists direct codebase access, Plan Mode, diffs, and git integration, and it names local, IDE, and sandboxed cloud environments, so the local machine is one option of three. The uses it describes extend past the prototype too. According to the guide, a lean team uses Claude Code to ship features across a growing codebase, migrate legacy code left from the MVP (minimum viable product) days, and go from prototype to production without waiting on more headcount.